Priya, an operations analyst at a shipping firm, keeps a spreadsheet of links to the things her colleagues have built with Claude, because she has no place to look through them all. Her company is on a Claude Enterprise plan and her member role is set to "Custom," so her feature access comes from the custom roles assigned to her groups.

The capability she needs is "Organization artifacts in Explore (beta)," which lets members browse artifacts shared across the organization on Explore. It requires the Artifacts capability, so granting it alone isn't enough. An Owner can turn on both when editing her role in Organization settings > Roles. Until then, Priya can still open any artifact that someone shares with her by link. The capability is in beta.